`POST /v1/user_profiles/{id}` on the Claude API both sets and removes an end customer's zero data retention (ZDR) eligibility mark. Either way, the `anthropic-beta` header carries `platform-efs-attestation-2026-11-05` and no beta whose name starts with `user-profiles-`. Removal differs in the value, which is `null`:

```json
{"policy_attestations": {"efs_edc_20261119": null}}
```

Send this only after you've stopped sending that customer's requests with ZDR, because removing the mark doesn't stop them. Leave the mark if the customer also has Enterprise Frontier Safeguards through you.